**Which ids `prependPlugins` and `appendPlugins` honor in Claude Code**

`prependPlugins` and `appendPlugins` are the Claude Code settings that run an organization's mods (plugins that execute code) before or after users' mods. In managed settings, Claude Code skips any listed id whose plugin fails the conditions for counting as the organization's, such as a directory plugin that managed `enabledPlugins` doesn't set to `true`. A repository can't use these keys at all: Claude Code ignores both in a repository's settings file, so an administrator sets them in managed settings.